Handing the administrator a list titled "certificates to clean up" feels routine at a car rental company, which is retiring one of the clusters that let Claude check fleet availability. One wrong entry would break the clusters that stay.

When the certificate authority (CA) of a Claude Enterprise MCP tunnel is revoked, requests fail immediately on any install (copy of the tunnel stack) that still uses it. They keep failing until an Owner adds the CA again or you replace it.

Build the list by exclusion, using the fingerprints recorded at the start of the removal. Leave every CA recorded for a remaining install or added host. Also leave any new CA that one of them still has to move to. Give the Owner only the departing install's other fingerprints, to match and revoke under **Certificates**.